Ingrid's MCP tool for a school's IT department starts one big installation that runs for 12 minutes. No smaller steps finish along the way, so there is no natural moment to report, and Claude Code, connected over HTTP, gives up after five silent minutes.

Sending a progress update after each finished part works when the parts are short. When one part takes several minutes, the tool should send updates while it waits, for example every 30 seconds. It also needs a maximum wait. Without one, work that never finishes keeps the updates flowing, and Claude Code could wait for hours. In the MCP Python SDK:

```python
import asyncio

# Inside the async tool, which has the parameter ctx: Context
await start_install(version)  # Ingrid's own function
seconds = 0
while not await install_finished():  # Ingrid's own function
    if seconds >= 1200:  # her chosen maximum: 20 minutes
        return "The installation did not finish in 20 minutes."
    await asyncio.sleep(30)
    seconds += 30
    await ctx.report_progress(seconds)
```